**Permission rule format in Claude Code: `Tool` and `Tool(specifier)`**

Claude Code permission rules take one of two forms, `Tool` or `Tool(specifier)`. The first form, a tool name with no parentheses, matches all uses of that tool. `Bash` matches all Bash commands, `WebFetch` matches all web fetch requests, and `Read` matches all `Read` tool calls. The second form adds a specifier in parentheses to target specific uses.